A gross margin of exactly 100% from QuickBooks data, or real revenue paired with zero expenses, means that the number came from the faulty profit-and-loss summary. The response is to leave that figure unreported and work it out again from the rows. Skills are to look for both symptoms before publishing any margin figure, under a sanity check given in `quickbooks-report-traps.md` in Anthropic's Small Business plugin.